**Q: A teammate told me to URL-encode a Zoom meeting UUID twice when it begins with a slash. Is that really a thing?**

It is. For a Zoom REST API "404 Meeting not found" error, the common-fixes table in the partner-built Zoom plugin (anthropics/knowledge-work-plugins) says to check UUID encoding and to double-encode meeting UUIDs that start with `/`. Double-encoding means calling `encodeURIComponent` on the UUID and then again on the result. The plugin's example also applies the rule to UUIDs containing `//`:

```javascript
// UUID starts with / or contains // → double-encode
const uuid = '/xyzAbC123==';
const encoded = encodeURIComponent(encodeURIComponent(uuid));
fetch(`https://api.zoom.us/v2/meetings/${encoded}`, { headers });
```

Encoding isn't the only possible cause. The same reference lists a deleted meeting, an expired meeting (30 days after last use) and an invalid meetingId.